Anthropic's xlsx skill, from the anthropics/skills repository, says that when Claude edits an existing spreadsheet, the file's conventions must be matched exactly, and that they override every guideline in the skill itself. Claude first finds the designated input cells, which a distinct font color, fill or shading marks. It writes only in those cells and leaves every existing formula untouched.